**Q: We keep secrets in Azure and use Claude Code daily. Is there a shortcut for putting our Claude data under an encryption key we own?**

Yes. The feature is called customer-managed encryption keys (CMEK), and Claude Code can set it up with Azure Key Vault if you give it this prompt:

```text
/claude-api help me configure a customer-managed encryption key with Azure Key Vault
```

The job has three parts: you create a key in your own Azure Key Vault, you give Anthropic access to that key, and you put the key to use in Claude Platform or Claude Enterprise. CMEK has to be turned on for your Anthropic organization before you begin, along with a few other prerequisites on the Claude and Azure sides.